Shoppers ask a camera store's buying advisor about a lens announced in August 2026. The developer assumed that the model would know it, reasoning that Claude Fable 5.1 came out on September 1, 2026.

A release date and a knowledge date are different things. Claude Fable 5.1 (`claude-fable-5-1`) has a reliable knowledge cutoff of June 2026, meaning the date through which its knowledge is most extensive and reliable. Its training data cutoff is also June 2026. An August product launch falls after both.

The advisor should therefore put the spec sheets of newer products into the request, where the 1M-token context window leaves ample room. Moving to Claude Fable 5.2 would not close the gap, since its knowledge cutoff is June 2026 too.